**Design note: what a compaction summary carried in a ticket-processing agent**

*Context.* SDK-based automatic context compaction, enabled with `compaction_control` in the Anthropic Python SDK (0.74.1 or later), swaps an agent's history for a summary that Claude writes. After the swap the summary is all the agent has, so its contents decide whether the work can continue. The Claude Cookbook demo of November 24, 2025 offers a reference case.

*The task.* The agent handled 5 support tickets, each through 7 steps: fetch, classify, research, prioritize, route, draft and complete. It finished all of them without hitting context limits.

*Layer one, the record of work.* The summaries listed each ticket by ID with its category, its priority and the team that received it, along with overall progress. That record preserved quality, and no ticket lost proper classification, priority, routing or response.

*Layer two, knowledge gained on the way.* The summaries also held what the agent had learned:

- Knowledge base facts, such as password reset links expiring in 1 hour and refunds taking 5-7 business days.
- Gaps, such as the absence of shipping information in the knowledge base.
- Routing patterns, such as billing-team for billing and payment inquiries and product-success for features, integrations and plan comparisons.
- Remaining work, down to the note that TICKET-5 was at step 3 of 7.

*Rationale.* The demo compared this to human support staff, who solve a ticket, write a brief note in the system, close it and move on. They do not keep each article and complete draft open for the next customer.

*Scope.* The SDK-based approach fits older models or a cheaper summarizer. On Opus 4.6, server-side compaction is recommended.